According to the `CLAUDE.md` of `anthropic-sdk-typescript`, SDK code must never fail on data that its version doesn't recognize. The API adds enum members, union variants and fields, and a new one has to flow through the user's process. Contributors handle the cases they know and pass everything else through untouched, above all in streaming and middleware code, where a failure tears down the caller's response. A permission or security decision is the exception and treats an unrecognized value as a denial.